Sana is a data analyst at a gym chain. She lets an AI application run queries on the membership database, but she keeps pasting in the table layout and a few sample queries before it produces anything useful.

A single Model Context Protocol (MCP) server can supply all of that, because a database server can combine the three server primitives. Tools, which are executable functions, do the querying and are run with `tools/call`. A resource, which is a source of contextual data, holds the database schema and is retrieved with `resources/read`. A prompt, which is a reusable template, carries few-shot examples of how to interact with the tools and is fetched with `prompts/get`.

Sana moves her table layout into the resource and turns her sample queries into the prompt's examples. The MCP client discovers all three kinds through the `*/list` methods.